One error code for a missing resource across Model Context Protocol (MCP) servers, JSON-RPC `-32602` (Invalid Params), was the goal of a Standards Track proposal dated 2026-01-28. That proposal is SEP-2164, "Standardize Resource Not Found Error Code", and it has reached Final status. Anyone implementing MCP should read it as the record of what was accepted and why. Changes made to the protocol after finalization do not appear in it, and the binding rules are in the current MCP specification together with its changelog.